**Carrying past cycles and anonymization rules forward**

When engagement surveys repeat every quarter, earlier cycles and the team's anonymization rules are relevant each time a new export arrives. Claude Cowork can keep both attached to the work from one quarter to the next. To get this, choose the parent engagement folder and create a project from it. The advice applies to teams on a quarterly survey cadence.